An eyewear shop's manager is planning a video with Claude in which the model removes her sunglasses partway through a shot. His starting photo shows the glasses on, and it is unclear whether a new picture is needed. The QuickDesign skill treats this as a borderline case that could go either way, and its instruction to Claude is "Ask the user before burning credit." The question belongs in the plan summary, which the user sees before generation. The skill gives this wording:

"Seg 2 needs glasses-off at the close. Source has glasses on. Generate a glasses-off reference image (~24cr) or trust the action line and risk the reference winning?"

The manager then picks. A new reference image costs about 24 credits. Trusting the action line, the prompt's description of the movement, avoids that edit but risks the original glasses-on image prevailing.